A Mac user who saw Claude Code refuse more actions, or found more apps with reduced access, after the December 3, 2026 release was seeing the newer safety rules that version 2.1.335 applied to computer use. Anyone enabling the feature afterwards met a dialog with warnings before it switched on, though existing users skipped that step. The dialog appears when turning on computer use in `/mcp` on macOS.